**Using an auth token instead of an API key with the Anthropic Go client**

*My shell exports `ANTHROPIC_AUTH_TOKEN`, not `ANTHROPIC_API_KEY`. Do I have to read it with `os.Getenv` and hand it to the client for my Managed Agents script?*

You don't. A client created with no arguments finds credentials in the environment by itself:

```go
client := anthropic.NewClient()
```

It can use `ANTHROPIC_API_KEY`, `ANTHROPIC_AUTH_TOKEN`, or a profile saved by `ant auth login`. Your token variable is one of those three, so the bare call covers it. This is the preferred form for local development, and it avoids hardcoding a key.

The explicit form is reserved for times when a specific key must be injected:

```go
client := anthropic.NewClient(
    option.WithAPIKey("your-api-key"),
)
```